**I read a workspace and a channel through the Claude Tag API and can't find their Bundles anywhere. Am I missing a call?**

You aren't. The Claude Tag API, in beta for Claude Enterprise organizations, has no endpoint that lists the Bundles of one channel or workspace. The lookup runs from the other side. A Bundle is a named set of access such as connectors and repositories, and its targets are its attachments to channels and workspaces. List each Bundle's targets and look for your channel's `slch_` ID or its workspace's `slws_` ID, since a workspace target also covers the workspace's channels. Check claude.ai for Bundles attached to anything else, such as your Slack defaults.